Requests that reach an LLM gateway from Claude Desktop don't all carry the same beta value for the provider's Auto mode review; the value depends on the Claude Code version. A gateway that recognizes just one of the two doesn't meet the requirements for Auto mode checks. In the `anthropic-beta` header it must accept and forward, unmodified, `dangerous-tool-use-2026-10-15` from newer Claude Code versions as well as `dangerous-tool-use-2026-09-03`.